**Code review: the `format` prompt in a Python MCP document server**

This change adds a Model Context Protocol (MCP) prompt, a pre-written instruction template that clients can use. `mcp` is the existing server object, and `Field` is already in scope.

```python
@mcp.prompt(
    name="format",
    description="Rewrites the contents of the document in Markdown format."
)
def format_document(
    doc_id: str = Field(description="Id of the document to format")
) -> list[base.Message]:
    prompt = f"Reformat {doc_id} with markdown syntax."
    return prompt
```

**Approved: the decorator and signature.** The decorator carries a name and a description, and `doc_id` is described through `Field(description=...)`. The `list[base.Message]` annotation is the right return type.

**Change 1: add the import.** Nothing in the file defines `base`. Message types such as `base.Message` and `base.UserMessage` require this line:

```python
from mcp.server.fastmcp.prompts import base
```

**Change 2: match the return value to the annotation.** The function promises a list of messages that can be sent directly to Claude, but it hands back a bare string. Replace the last line with `return [base.UserMessage(prompt)]`. The list form also leaves room for a more complex prompt, with multiple user and assistant messages, if one is needed later.

**Change 3: refer to the server's tool.** An MCP prompt can direct Claude to the tools that its server provides. The Claude Academy version of this `format` prompt takes a document ID, asks for headers, bullet points, tables and so on as necessary, and includes the instruction "Use the 'edit_document' tool to edit the document." The submitted text asks for markdown but never says how to save the changes.